Putting a general-purpose AI system, or some other AI system, inside a product that carries the company's own name or trademark leads to provider treatment for that product. The EU AI Act role assigned in this situation is product manufacturer. That is the test applied during role classification by the ai-inventory skill, part of the ai-governance-legal plugin in Anthropic's claude-for-legal repository, which marks its role reasoning for a lawyer to check against the Act's current text.